**Does an application have to author any async instructions or markers?**

It doesn't have to write the text that the Claude Messages API inserts for async tools, and it doesn't parse that text either. The API supplies it. One piece of it can affect how much room is left in a conversation: a brief addition to the system prompt that occupies context window space without being counted in input tokens. The API might make that addition when `tools` includes the wait tool, which Claude calls to pause until a slow call's result arrives.